**Q: So I've been playing with the Uber plugin in Claude, and my hunch is that being exact about where I start and where I'm going matters for the price it quotes. Am I right about that?**

Your hunch matches what the plugin's marketplace listing says. Among the things it describes users doing with the Uber plugin for Claude is this: "Ensure accurate pricing by providing a precise pickup and dropoff location". Both ends of the trip are named, so precision applies to the place where you'll be picked up and to the place where you'll be dropped off. The plugin estimates fares between two locations in the United States, and the listing ties the accuracy of the price to how precisely you give those two locations.